When an application has to reach several Model Context Protocol (MCP) servers, it does not route them all through one shared component. The host application, meaning the program that a person works in, instantiates a separate component for each server, and every one of those components carries exactly one direct communication with its own server. These per-server, protocol-level components are called MCP clients.